**I was under the impression a Managed Agent gets either Anthropic's built-in toolset or MCP tools. Do I need two agents to use both?**

One agent is enough, because both toolsets fit in the same `tools` array. In the TypeScript SDK:

```typescript
const agent = await client.beta.agents.create({
  name: "MCP Agent",
  model: "claude-opus-5-6",
  mcp_servers: [
    { type: "url", name: "my-tools", url: "https://my-mcp-server.example.com/sse" },
  ],
  tools: [
    {
      type: "agent_toolset_20260401",
      default_config: { enabled: true, permission_policy: { type: "auto" } },
      configs: [
        { name: "web_fetch", enabled: false },
        { name: "web_search", enabled: false },
      ],
    },
    { type: "mcp_toolset", mcp_server_name: "my-tools" },
  ],
});
```

This setup turns both web tools off; enable them only when the job needs the web. Under the `auto` permission policy, a call can pause for your approval. Answer `deny` when nobody is watching the run, and never answer `allow` to every paused call.